**Conversation labels in Claude Code's screen reader mode**

`you:`, `claude:`, `tool:` and `Permission Required:` are the labels that the Claude Code CLI adds in screen reader mode (version 2.1.181 or later). `you:` begins the user's messages, `claude:` begins Claude's replies, `tool:` begins tool activity, and `Permission Required:` begins permission prompts. Because the labels are searchable, the terminal's search feature can be used to jump between parts of the conversation.